**Agent: for open-ended tasks only**

An agent is a build on Claude Platform in which Claude picks each next step with the tools it is given. Choose one only for an open-ended task, where it's hard or impossible to predict how many steps are needed and the steps can't be written down ahead of time. For example, a customer reports a missing parcel. Claude looks up the order history, finds that the parcel went to an old address, and reads the policy articles on wrong addresses. It then issues a refund, which a person approves, or updates the ticket.